**Timing one kind of helper agent**

Victor leads a QA team and wants to record when the reviewer agent from his team's plugin finishes in Claude Code. His current script fires for every delegated agent, including exploration and planning ones, and he deletes the extra rows by hand.

Claude Code hooks on `SubagentStart` and `SubagentStop` fit, since their `matcher` (the filter on a hook event) is compared with the agent type. Both events take the same values: `general-purpose`, `Explore`, `Plan`, custom agent names, or plugin-scoped names like `^my-plugin:reviewer$`. The colon in a plugin-scoped name makes the matcher an unanchored regular expression, so `^` and `$` give a whole-string match:

```json
{
  "hooks": {
    "SubagentStop": [
      {
        "matcher": "^my-plugin:reviewer$",
        "hooks": [
          { "type": "command", "command": "/path/to/record.sh" }
        ]
      }
    ]
  }
}
```

Victor adds a matching `SubagentStart` entry to capture start times.